# Decision guide: Kubernetes or Cloud Run for a Claude apps gateway

The Claude apps gateway is a stateless Linux service, part of the `claude` binary, that developers sign in to through an OIDC identity provider. It runs on both Kubernetes and Cloud Run, and the two platforms differ in how you supply the config and the address.

| Concern | Kubernetes | Cloud Run |
|---|---|---|
| Config | Mounted from a ConfigMap, with secrets from a Secret | Mounted as a secret volume |
| Address | `listen.public_url` is the Ingress hostname | `public_url` is the `https://` origin of an internal load balancer |

**Choose Kubernetes** if you already operate a cluster. The gateway runs as an ordinary Deployment, and TLS terminates at the Ingress. Inside `gateway.yaml`, secrets are referenced as `${file:/path/to/secret}` or as environment variables. Readiness checks go to `GET /readyz` and liveness checks go to `GET /healthz`. Use the platform's workload identity in preference to static keys.

**Choose Cloud Run** if you can give the service a private address. The `*.run.app` URL resolves to a public address and `/login` rejects public addresses, which is why the internal load balancer is needed. There is one exception: the Cloud Run URL works when `*.run.app` resolves privately on your network, through Private Service Connect and a Cloud DNS private zone.

Two further Cloud Run settings matter. The default `listen.port` of `8080` already matches Cloud Run's default `PORT`, so either leave it alone or write `port: ${PORT}`. Also set `min-instances: 1`, which avoids a cold OIDC discovery on the first request.